`safeguards_storage` and `transcripts_storage` are the two storage fields on the Claude Platform Admin API's create-workspace call for Enterprise Frontier Safeguards (EFS). For a workspace linked to a customer who holds their own bucket, both take the one bucket registered for that customer. Their SDK names are:

| SDK | Field names |
| --- | --- |
| Java, PHP | `safeguardsStorage`, `transcriptsStorage` |
| C#, Go | `SafeguardsStorage`, `TranscriptsStorage` |

The request needs a credential that can attach storage.